**Q: I keep seeing both "Claude Code SDK" and "Claude Agent SDK" in blog posts. Are these two separate products I need to choose between?**

No, they are one SDK under an old name and a new one. Anthropic announced in its article "Building agents with the Claude Agent SDK," dated September 29, 2025, that it was renaming the Claude Code SDK to the Claude Agent SDK. The Claude Code SDK was the agent harness that powers Claude Code, Anthropic's agentic coding solution. Anthropic's stated reason for the change was that this same harness "can power many other types of agents, too," and the new name was meant to reflect that broader vision beyond coding.